**`iss` and `tenant` in a workload authorization grant**

`iss` holds the customer's issuer URL, an Anthropic URL that identifies the organization running the agents. `tenant` holds the ID at the end of that URL, and the ID is opaque. Anthropic sets both claims in a Claude Managed Agents workload authorization grant, the short-lived JWT sent to your authorization server (beta, available by request).

```json
{
  "iss": "https://identity.anthropic.com/issuers/iss_abcdefghijklmnopqrstuv",
  "tenant": "iss_abcdefghijklmnopqrstuv"
}
```